`resources/directory/read` in SEP-2640, the Model Context Protocol (MCP) Skills Extension (Final, created 2026-04-23), is most useful in three situations: dynamically generated skills whose entry says `"resources": "dynamic"`, resource trees that are not skills, and getting the server's current view of a directory without first refreshing the entry. An entry is the skill record returned by `skills/list` or `skills/get`. When it carries a `resources` manifest, the host application already knows every file and MAY answer what a directory contains from the entry alone.